An Anthropic federation rule matches token claims, so request a sample Microsoft Entra token and decode its payload first. If `ver` reads `1.0`, which can happen when an existing app registration is reused as the Claude API audience, the claims have different names and values from those in the standard Azure setup. That setup expects v2.0 tokens, and the audience registration gets them through `requestedAccessTokenVersion: 2`, applied in `az ad app update` with this argument:

```bash
--set api.requestedAccessTokenVersion=2
```